`speed` (`Speed` in C# and Go) is the parameter to remove for a standard-speed Claude Opus 5.6 request. On the Messages API, also remove the `fast-mode-2026-02-01` beta header if you send it. On Claude Managed Agents, `speed` is removed from the agent's `model` object (`Model` in C# and Go). A Messages API body at standard speed:

```json
{
  "model": "claude-opus-5-6",
  "max_tokens": 4096,
  "messages": [{ "role": "user", "content": "..." }]
}
```